# Lecture notes: scope, content and chain in the preserved-thinking check

Preserved thinking applies to Claude Fable 5.2, Claude Mythos 5.2, Claude Fable 5.1, Claude Mythos 5.1, Opus 5.5+, Sonnet 5.5+ and Claude Haiku 5.5. When a client replays a transcript to the Claude API, the `signature` on each `thinking` block must agree with the conversation that precedes it. Three questions decide the outcome.

**1. Scope: which parts of the request are examined?** The conversation check looks at `system`, `tools` and `messages`, and no other request parameter. A threshold compaction block, produced by the API's own compaction, narrows the scope further: the check on `messages` restarts at the last such block and ignores the messages before it. Whether the current model can read a block at all is a separate model check.

**2. Content: is what was already sent still the same?** A short list of differences is forgiven, and everything else in scope is an edit. Whitespace inside text, `tool_use.input` values, the text of tool results and image bytes all count.

**3. Chain: which thinking blocks came back?** The kept blocks must form one contiguous window of the original sequence. For original blocks A, B, C, D:

| Replayed | Result |
|---|---|
| B, C, D | Accepted, front trimmed |
| A, B | Accepted, back trimmed |
| B, C | Accepted, both ends trimmed |
| A, C, D | C fails, since it follows the gap |

A reorder fails in the same way.

The Python diff script `prefix_diff.py` mirrors this division. It says when it compared from a compaction block. Its `MATCH` or `MISMATCH` verdict covers content and excludes thinking blocks, while its `!` line, printed as `CHAIN-BREAK`, covers the chain. A `CHAIN-BREAK` counts in the exit status, so a `MATCH` beside it still describes a broken pair.